**Picking an available tool in a MakeBox CRM connection**

Choosing among the tools available in the current MakeBox CRM (customer relationship management) connection is one job inside the Claude marketplace plugin AI CRM by MakeBox. Explaining operations that are unsupported is another. The plugin, whose connector Makebox Crm connects to `mcp.makebox.ai`, places both of these jobs in a single component, listed as `makebox-crm-api`.